Controls are the items that Security posture evaluates on its page in claude.ai Organization settings. Each one stands for a single recommended setting or practice; single sign-on is an example. Every control has a display name and an identifier, and the identifier does not vary from one organization to another. Two further values are possible but not present on every control: the current value, `current_value`, and the recommended value, `desired_state`.